**Q: We prototyped async compaction with Claude Opus 5.6 on the Claude API and are moving to the Messages API on Amazon Bedrock. Same model support, I take it?**

The Amazon Bedrock list is shorter, and Claude Opus 5.6 is not on it. Background compaction, which builds a summary while the chat keeps going, is in beta there through the Messages API (beta `compact-2026-09-04`) for eleven models: Claude Fable 5.1, Mythos 5.1, Fable 5, Mythos 5, Opus 5.5, Opus 5, Opus 4.8, Opus 4.7, Sonnet 5.5, Sonnet 5, and Haiku 5.5.

Amazon Bedrock (bedrock-runtime) counts as a separate platform with a list of its own. That one does include Claude Opus 5.6, through the InvokeModel API.